Engineers at an e-learning quiz generator want to benchmark new prompts, and one suggests charging the runs to their largest client, a university whose Claude organization is already connected and has plenty of room under its cap.

Linked billing (Claude Platform OAuth, beta) doesn't allow that use. An operator, the company running the app, bills a customer only for the Claude usage that the customer and their users cause in the operator's product. Quizzes that the university's lecturers generate qualify, while the company's own experiments don't. State this rule in your product before real customers link.

The payer is chosen on each Claude API request: `bill_to` set to `"user_profile"` in `billing_policy` charges the customer, while `"self"` or no `billing_policy` charges you. Check each request's profile ID, since naming another linked customer's profile bills that customer with no error.